Rhea administers Claude for an engineering firm. A colleague mentions that Claude built a spreadsheet during a chat last week, and Rhea wants the file itself. So far she has asked people to forward such files by email, which is slow.

The Compliance API, part of the Claude API, has an endpoint for this called "Download a Claude-generated file". It returns the binary content of a file that the assistant created through tool use in a Claude chat. The request is:

```
GET /v1/compliance/apps/chats/generated-files/{claude_gen_file_id}/content
```

Rhea fills in `claude_gen_file_id` with the file's id, which she reads from `chat_messages[].generated_files[].id` in the response of `GET /v1/compliance/apps/chats/{claude_chat_id}/messages`. What comes back is the file's binary content, so her script writes those bytes to disk.